`tools/prep_character.py` in the anthropics/claude-desktop-buddy repository resizes GIFs for a custom desk pet character. It takes source GIFs at any sizes and produces a 96px-wide set in which the character is the same scale in every state. Character GIFs are 96px wide, and a height of up to about 140px stays on the 135×240 portrait screen. They should be cropped tight to the character, because transparent margins waste screen and shrink the sprite.